The build-connector skill, one of the skills in Anthropic's Small Business plugin, has Claude describe a connector's reach before creating it. A connector is a link between Claude and one of the owner's tools, and its scope is what it can see and do there. Connecting first and mentioning scope only if asked is listed as the wrong approach, because an owner who doesn't know the scope beforehand can't meaningfully say yes to it.